A code review bot sends Claude a long history that includes Claude's earlier reasoning. On one request the cheap reuse stops partway through that history, although the bot's tools and instructions still read from storage as usual.

A dropped thinking block can produce this pattern in prompt caching. Thinking blocks hold Claude's reasoning, and when the Claude API drops one that isn't preserved on a request, the cached prefix changes from that block's position onward on that request. The messages cache is invalidated, while the tools and system caches remain valid, which matches what the developer observed. Thinking blocks that the receiving model can read, passed back unchanged, keep the cache intact. The bot should therefore return such blocks exactly as it received them when it builds the next request's `messages`.